**Claude Code: Show Logs** is a Command Palette command in the Claude Code VS Code extension that displays the extension's log. It is the step to take when the chat panel still doesn't load after you have updated the extension to v2.1.309 or later and run **Developer: Reload Window**. Copy the log, remove anything private from it, and report the issue at https://github.com/anthropics/claude-code/issues. That tracker is public, so the cleanup comes before the report.